`/campaign-report` is a command in Windsor.ai for Paid Media, the plugin Windsor.ai made for the Claude marketplace. Running it produces a campaign performance report that spans every connected ad account. The platforms it reports on are Google Ads, Meta Ads, TikTok Ads, LinkedIn Ads, Microsoft Ads, Amazon Ads and ChatGPT Ads.